**Q: Those progress notes between tool calls on Claude Opus 5.6 are just UI chatter, right? I planned to strip them before the next request.**

Keep them. On Claude Opus 5.6, progress updates are `thinking` blocks that hold text between tool calls, so they follow the same rule as every other thinking block: send them back in their original position.

Empty thinking blocks are included in that rule. They are common, because `thinking` blocks on Claude Opus 5.6 are empty by default. When you return tool results through the Messages API, echo the assistant message as you received it. Edited, reordered, or partly dropped thinking blocks return a 400 error.